**Which login screen employees see**

Priya manages accounts at a publishing house where everyone signs in to work tools with Okta. She is writing onboarding notes for Claude and needs to say which login screen editors will meet.

The house deploys Claude Desktop on 3P (third-party) with Amazon Bedrock and uses in-app AWS sign-in, in which users authenticate through AWS IAM Identity Center from a **Sign in with AWS** page in the app. After the AWS access portal opens in the system browser, Identity Center redirects the user to whichever identity provider the organization has configured: Entra ID, Okta, Google Workspace, or the Identity Center built-in directory.

Because the house has configured Okta in Identity Center, editors land on Okta. The browser flow runs on the host, outside the sandbox, so it uses their existing identity-provider session and any security keys or passkeys on the device.